**OIDC issuer registration for tunnel stacks**

An OIDC issuer registration covers the identity provider whose tokens your MCP tunnel stack presents under programmatic access, the Workload Identity Federation mode. Example providers are a Kubernetes cluster, AWS IAM, Google Cloud, and GitHub Actions. An organization that lacks an issuer for its provider adds one on the **Issuers** tab at `platform.claude.com/keys/workload-identity`. MCP tunnels are a research preview feature of Claude Platform.